The developer of a solar-installation planner on Claude Sonnet 5.5 stopped her code from re-rendering the system prompt, reran her tests, and still sees entries about lost reasoning. Was the fix wrong?

She should look at the entry type, because two checks share the response. The preserved-thinking prefix check compares each `thinking` block with the system prompt, tools and messages that produced it, and reports `prefix_binding_mismatch`. That is the only metric for edits made by the app's own code. A second check reports `model_binding_mismatch` when a conversation moves to a model that cannot read a block.

With `drop_block` set in the eval runner's configuration (never in production code), record `input_transformations` per response and keep two counts. The target after fixes is no `prefix_binding_mismatch` entries. Model entries are counted separately and still reported, since they are lost reasoning.